# Decision guide: does this Server Card result need action?

A Server Card is an optional JSON document describing a remote MCP server. The MCP Inspector web client (2.21.0 and later) reports on it in two places. One is **Server Card** inside **Connection Info**, shown for Streamable HTTP and SSE connections, which loads the card from the location saved at import or else from `<server URL>/server-card`. The other is the **Server Card Hosting Checks** report, opened by **Run hosting checks** there or by **Check** on the import dialog's split button.

| What you see | What it means | Action |
| - | - | - |
| Status `400`, `404`, `405`, `406` or `410` | No card is offered. Connection Info shows this neutrally, never as a warning, and the hosting checks skip the rest. | None, unless you meant to publish a card. |
| Any other error status, or a card failing validation | Connection Info shows an error. | Repair the card or its endpoint. |
| A failure in the report | A requirement is unmet, such as a schema error or a missing CORS header. | Fix it. |
| A warning in the report | A recommendation was missed, such as a wrong media type, plain HTTP or a different `Cache-Control`. | Follow it where you can. |
| Catalog cards marked skipped | For a domain's AI Catalog, only the first 20 listed cards are checked. | Enter a skipped card's own URL with **Check**. |

Start with the **Document** group, which holds Reachable (a 2xx answer to a plain `GET`), Schema, Media type and HTTPS. Failure and warning grades come from the ext-server-card discovery guidance, with the `sep-2127-server-card` conformance scenario settling what that guidance leaves open.